**Q: I'm curious about the backstory. What problem was Triple Whale trying to fix in the first place, and was AI an afterthought?**

A: The problem was fragmented data. According to Triple Whale, brands have their data scattered across multiple platforms, which keeps them from truly understanding the whole business and, in the end, from making confident decisions. By the company's account, AI was part of the plan from the beginning. Anthony DelPizzo, Director of Product Marketing at Triple Whale, put it this way in Anthropic's case study on the company: "Our founders faced these challenges running a brand firsthand, and, since our origin, believed AI would be the unlock to solving them."